On the Pro plan, Claude Code's dynamic workflows start out off, while on other plans they start out on. A Pro user who wants them can add this to a settings file:

```json
{
  "enableWorkflows": true
}
```

Someone on a plan where workflows are on by default can write `false` to stop them personally. This Boolean, `enableWorkflows`, is accepted in any settings file and has no value until you give it one. It can't override anything else that has turned workflows off.